**Version and beta values for listing Claude Tag Bundle credentials**

The values `2026-10-21` and `experimental-claude-tag-2026-10-21` both appear in Anthropic's sample call to the Claude API's beta List Bundle Credentials endpoint for Claude Tag. The plain date is sent in the `anthropic-version` header, whose type is string. The longer value is sent in `anthropic-beta`, whose type is an array of `AnthropicBeta`. Both headers are marked optional for this endpoint. In curl they are written like this:

```bash
-H 'anthropic-version: 2026-10-21' \
-H 'anthropic-beta: experimental-claude-tag-2026-10-21'
```